**Why batch items with edited history do not fail**

A batch can finish with no item failing on thinking validation even though its conversations have rewritten earlier turns. On Claude models with preserved thinking, such as Claude Fable 5.2, mismatched thinking blocks in a batch item are dropped, or on some models may be let through, as long as the field that accepts `drop_block` or `error` is left unset. No diagnosis header comes back to name the cause. To turn mismatches into item failures, give the field the value `"error"`. This is how the Message Batches API handles the check.